Has a team built its integration on a preview shape, or on one of the earlier APIs, and now wants the generally available Claude Managed Agents? Such a GA version exists, and routes to it are provided from both of those origins. Managed Agents calls these routes migration paths, and their target is GA managed agents.